**Why a Redshift Data API connection returns `ValidationException`**

A request that names both a provisioned cluster (`ClusterIdentifier`) and a Serverless workgroup (`WorkgroupName`) fails with `ValidationException`, and so does one that sends `DbUser` with a `WorkgroupName`. The temporary credentials behind `DbUser` come from `GetClusterCredentials` and are limited to provisioned clusters. For a credential that suits both kinds of target, the Amazon Redshift Data API accepts a Secrets Manager secret holding `{username,password}`, passed in the field `SecretArn`. Anthropic's redshift plugin in claude-tag-plugins records these rules in its action reference.